A laundry-pickup service answers text messages through the Claude API with the model's reasoning disabled for speed. When the developer tries a different Claude model with an otherwise identical request, the setting is rejected.

Turning thinking off is not available everywhere. Some Claude models accept a setting that turns thinking off, or turns off only up-front thinking (the reasoning that comes before the first visible output), and they do so at some effort levels. Other models reject the setting.

So support depends on two things: the model and the effort level, which sets how many tokens the model spends. Before switching models or changing effort, the developer confirms that the new combination accepts the `thinking` setting the code sends. Where it is accepted, the eval still decides, because turning thinking off can cost a large share of quality.